Dana, a technical writer, is getting release notes drafted by Claude in a Slack thread when Claude reports that it was disconnected partway through. Her instinct is to abandon the thread and paste the whole request into a new one.

Claude Tag recovers in the same thread. A disconnect means the sandbox machine running the session stopped mid-turn, and the message itself says what to do. If it says how long to wait, Dana waits that long. If Claude hasn't posted by then, or if the message asks for a mention, she mentions `@Claude` in the same thread. Claude runs the interrupted step again. Dana should then check the files and drafts from before the disconnect and ask Claude to redo anything that's missing. One exception: when the message says there's no need to mention Claude, she simply waits for its next post.